`DefaultAzureCredential`, imported from `azure.identity`, is the credential passed to `get_bearer_token_provider` when Python code authenticates to Claude in Microsoft Foundry with Microsoft Entra ID. The resulting provider goes to the `AnthropicFoundry` client of Anthropic's Python SDK. Entra ID authentication must be enabled on the Foundry resource. Replace `example-resource` with your resource name, and set `model` to the deployment name, here the default for Claude Haiku 5.5.

```python
from anthropic import AnthropicFoundry
from azure.identity import DefaultAzureCredential, get_bearer_token_provider

token_provider = get_bearer_token_provider(
    DefaultAzureCredential(), "https://ai.azure.com/.default"
)

client = AnthropicFoundry(
    resource="example-resource",
    azure_ad_token_provider=token_provider,
)

message = client.messages.create(
    model="claude-haiku-5-5",
    max_tokens=1024,
    messages=[{"role": "user", "content": "Name three primary colors."}],
)
print(message.content)
```